**Decision guide: matching a request to a Form Creator skill**

The Form Creator plugin for Claude works with Jotform forms, and its marketplace listing shows six included skills, each a named part of the plugin with a stated purpose: create-form, edit-form, display-form, list-forms, list-submissions and analyze-submissions. The questions below sort several common requests among them.

**Is a new form wanted?** That request belongs to create-form. This skill makes a new form, survey, registration, RSVP, feedback form, order form or quiz. Its input can be a description, an uploaded file or a web page, and copying or importing an existing form also falls under it.

**Is the user looking for a form, or asking which forms they have?** The skill for this is list-forms, which finds or lists the user's forms by name, topic or date.

**Does the user want to open one particular form?** Seeing or trying a specific existing form is the job of display-form. Its description sets two limits: it is not for finding or listing forms, which list-forms handles, and it is not for sharing the form's link.

**Is the question about what people answered?** Counts, averages, ratings, trends, common themes and summaries come from analyze-submissions, and its scope includes this week's responses. A question such as "How many people chose each option this week?" fits here.

The two remaining skills are edit-form, for changing a form that exists, and list-submissions, for reading individual responses.